`TryPickText`, called on `delta.Delta`, is the second of two checks that pull text out of a stream in the Claude API C# SDK. The first check, `streamEvent.TryPickContentBlockDelta(out var delta)`, picks content block delta events out of the `RawMessageStreamEvent` items. When both checks succeed, `text.Text` holds a piece of text that can be written right away.

```csharp
if (streamEvent.TryPickContentBlockDelta(out var delta) &&
    delta.Delta.TryPickText(out var text))
{
    Console.Write(text.Text);
}
```